**There are a few low-quality sites I don't want my Claude Managed Agents agent pulling from. Must I list every site it *is* allowed to visit?**

No, a blocklist fits that case. In Claude Managed Agents (beta), the built-in web search and fetch tools, which search the web and retrieve content from URLs, can be restricted with either an allowlist of domains or a blocklist of domains. A blocklist names the domains to keep out, so you would enter just those few sites. An allowlist names the domains the tools may reach, which suits an agent meant to read only a small known set. The restriction is optional.